"Send the request, then start listening" seemed the natural order to the developer of a podcast show-notes generator. In testing, though, the activity log sometimes began partway through the agent's work.

The cause is how Claude Managed Agents delivers events: a session's stream carries only the events that occur after it opens. Anything the agent does between the send and the opening of the stream never reaches that stream. The fix, called stream-first, reverses the two calls. With the beta sessions API in the Anthropic TypeScript SDK it looks like this:

```typescript
const stream = await client.beta.sessions.events.stream(session.id);
await client.beta.sessions.events.send(session.id, {
  events: [
    {
      type: "user.message",
      content: [{ type: "text", text: "Draft show notes for episode 12" }],
    },
  ],
});

for await (const event of stream) {
  console.log(event.type);
}
```

The `user.message` event is the instruction to the agent, and it goes out only once the stream is live.